Ravi, the Organization Owner for a small sequencing lab on the Claude Team plan, has a request in his inbox: a technician wants approval to connect Claude to her 10x Cloud Analysis account. The lab has never restricted which add-ons people may use. Ravi opens Admin settings > Connectors, clicks the "Desktop" tab and confirms that "Allowlist" is toggled off. The Desktop Extension Allowlist is what limits access to desktop extensions, so when it is off in a Team or Enterprise organization, all users can already access the Desktop Extension directory. He tells the technician to open the Claude Desktop App, go to Settings > Extensions, click "Browse extensions", choose "10x Genomics", click "Install" and authenticate with her 10x account.